Developers and founders who want one-to-one time with the teams behind Claude, along with live workshops and demonstrations of the latest capabilities, are the audience for a full-day event that Anthropic organizes. The individual sessions take the form of 1:1 office hours. That event, Anthropic's developer conference, is called Code with Claude.